# Troubleshooting: Claude Security reports an attack that cannot happen in your environment

**Applies to:** Claude Security (beta, Enterprise plans).

**Symptom.** A finding describes an attack that your deployment rules out. For example, it assumes that anyone on the internet can reach a service that only runs on an internal network.

**Cause.** Each project has a threat model, which Claude consults to decide what to flag and how severe each finding is. Claude writes it from your code. Code does not reveal everything, so the threat model can lack deployment context and the patterns that your company has accepted.

**Remedy.** Open the project's chat, explain why the finding is wrong, and ask Claude to update the threat model. You can also go to the Resources tab, edit the threat model yourself, and add supporting documents such as architecture docs. Severity is rated against the threat model, so this is also the place to correct when a rating looks wrong.

**Closing the finding.** Dismiss it with the reason that fits: false positive, accepted risk, duplicate, or another reason. Add a triage note to record why. The dismissal lasts. If a later scan reports the same issue, Claude matches the report to the dismissed finding and leaves it closed. Should your view change, you can reopen it at any time.

**Which model answers in the chat.** The project chat runs on a model that your team selects from the ones your organization allows. The scans themselves are powered by a Claude Mythos model, which users cannot access directly; they only receive its findings. Parts of Claude Security that need no Mythos-class reasoning, such as listing a project directory, may use other models.